For the first week of the new plan there is nothing to claim, and afterward a Team owner has to do the claiming: the team's Claude API credits become available once the Team plan has been active for 7 days. Meanwhile, the Claude Console organization's link to the subscriber's former individual plan has ended. Anyone whose application relies on included monthly credits should plan for this sequence when upgrading from Claude Max or Claude Ultra to Claude Team.